**Amazon Bedrock: account history and the prefix check**

Amazon Bedrock ties the prefix check's 400 error to an AWS account's history for four models: Claude Fable 5.1, Claude Opus 5.5, Claude Sonnet 5.5, and Claude Haiku 5.5. The prefix check fails when content before a resent thinking block has changed. With `prefix_mismatch_behavior` (beta) unset, the error applies to accounts whose first use of any Claude model on Bedrock came on or after August 31, 2026. An account with earlier first use can get the 400 error or no error.